**Container or just a crop tool? I maintain a small invoice-reading app by myself and can't decide.**

*Happy to keep it simple, but I'd like to know what I'm giving up.*

Decide by overhead. When running a container is too much for you, give Claude Fable 5.1 an image-cropping tool on its own: a tool that returns a chosen region of the image, cropped and enlarged. That is the lighter option, and it does help the model examine specific details in more depth.

What you give up is the full benefit. That comes from running Claude Fable 5.1 as an agent with a container that holds the raw images or videos plus basic image-processing libraries such as PIL and OpenCV. For a one-person project, the crop tool is a reasonable choice if operating the container is the obstacle.